When a general OAuth rule for Claude Platform and a rule written specifically for sign-in disagree, the sign-in rule wins for any request that signs a person in with Claude, a beta feature. Overlap exists because sign-in and Linked billing share much of their machinery: redirect URI rules, lifetimes, token requests, client authentication and endpoints. That common material is described under the title "OAuth endpoints and parameters".